For a code aesthetic, Anthropic's example prompt offers Claude JetBrains Mono, Fira Code and Space Grotesk. Editorial designs get Playfair Display and Crimson Pro, technical ones the IBM Plex family and Source Sans 3, and distinctive ones Bricolage Grotesque and Newsreader. These suggestions replace the fonts ruled out in the prompt's opening lines:

```
<use_interesting_fonts>
Typography instantly signals quality. Avoid using boring, generic fonts.

Never use: Inter, Roboto, Open Sans, Lato, default system fonts
```

The prompt is `<use_interesting_fonts>`, published on November 12, 2025 in "Improving frontend design through Skills".